**Which local sessions left beta in September 2026?**

*Terse one: Compliance API, local session endpoints. What went out of beta, when, and how do I pick those sessions out in code?*

The change came on September 24, 2026, and it covered Claude for Microsoft 365 sessions in four apps: Excel, PowerPoint, Word, and Outlook. For those sessions, the Compliance API local session endpoints, which deal with sessions on users' machines, came out of beta.

To identify them, look at `product_surface`. The sessions in question have values that begin with `office_agents`, so match on that prefix and not on the whole string.